Leila works in a support department and wants an automated helper that lives in her company's Zoom Team Chat. She has written backend Zoom automation before and wonders whether she can reuse it.

She can reuse the pattern. The `zoom-oauth` skill of the partner-built Zoom plugin in Anthropic's knowledge-work-plugins repository says a Team Chat bot uses the client authorization flow, also called the chatbot flow. It follows a pattern similar to basic Server-to-Server (S2S) OAuth, so the skill points bot builders to `examples/s2s-oauth-basic.md`.

The grant type differs, however: the chatbot flow uses `client_credentials` on a General app, while S2S uses `account_credentials`. The bot also has chatbot-specific scopes (permissions), covered in `concepts/scopes-architecture.md`. Leila begins with the chatbot part of `concepts/oauth-flows.md`, then adapts the S2S example.